**The model-as-judge F1 grader for DeepSearchQA-style questions**

The model-as-judge F1 grader in the Claude Cookbook's agentic search harness is a separate model call that scores an answer. It receives three inputs: the question, the gold (correct) answer, and the text extracted from the response's `<result>` tag. It reports which gold items were found and which extra items appeared outside the gold set, and precision, recall and F1 are computed from that report. The cookbook's Python helper `grade_response()`, from `utils/agentic_search.py`, runs it:

```python
grade = grade_response(client, GRADER_MODEL, SAMPLE_QUESTIONS[0], result["text"])
print(f"precision : {grade['precision']:.2f}")
print(f"recall : {grade['recall']:.2f}")
print(f"F1 : {grade['f1']:.2f}")
```